**Small changes and large features in Aqua**

Research and at least 3 questions are part of what a large feature receives in the Aqua plugin's workflow, whereas a small change follows a lean path under Ponytail, which Aqua's feature loop is partly built on. To choose between the two, the work is sized before it is built. This is stage 6 of AQUA, where features and changes are built, and the Claude marketplace listing names its component `aqua-feature`.